Two founders of a young design studio have never written down their preferred contract terms, and now a client has sent over a services agreement. They worry that a review tool expecting house rules will simply refuse to work.

When no playbook (the organization's list of standard contract positions) is configured, the review-contract skill in Anthropic's Legal Productivity Plugin, from the anthropics/knowledge-work-plugins repository, tells Claude to inform the user that none was found and offer two options. One is to help set up the playbook by walking through positions for key clauses. The other is to proceed with a generic review using widely accepted commercial standards as the baseline.

If the founders choose the generic route, the review must clearly note that it is based on general commercial standards, not the studio's specific positions. A qualified legal professional should still review the analysis.